A head of engineering at a furniture retailer has two camps on her team. One wants the most advanced AI design available, and the other wants something basic. She needs a fair way to settle the argument.

Anthropic's "Building Effective AI Agents" guide offers a decision framework for choosing an agent architecture. Its rule is to match architectural complexity to business value and not to choose by technical sophistication, because the right approach depends on constraints such as budget, timeline, complexity and risk tolerance.

The framework has enterprise teams answer these questions before looking at specific patterns:

1. What level of control do you need?
2. How complex is your problem domain?
3. What are your resource constraints?
4. Do you need deep domain expertise?

She can have both camps answer all four, then compare each proposed design against the answers.